**Q: I'm new to OAuth and building my first MCP client. When a permission error comes back, where do I find out what went wrong?**

Look in one of two places: the authorization server's response or the `WWW-Authenticate` header. Parsing the error information from either one is the first step of step-up authorization, the flow in which a Model Context Protocol (MCP) client requests a new token with more scopes. The MCP authorization specification, version 2026-07-28, defines it for HTTP-based transports.

When a token lacks a scope at runtime, the MCP server SHOULD send a response like this:

```http
HTTP/1.1 403 Forbidden
WWW-Authenticate: Bearer error="insufficient_scope",
                         scope="files:write",
                         resource_metadata="https://mcp.example.com/.well-known/oauth-protected-resource",
                         error_description="File write permission required for this operation"
```

Here `error` names the failure type, `scope` lists the minimum scopes the operation needs, and `error_description` is optional text for humans.